**The train/test wall**

The train/test wall is the separation between the two splits of an eval used to hill-climb a Claude-powered app, that is, to improve it round by round against fixed cases. Transcripts from the train split go to the analyzer, which studies failures and motivates changes. The test split supplies only the headline score. The wall is breached by opening test transcripts or by letting the content of test cases inform a proposed change, and once it is breached nothing distinguishes a real improvement from an overfit one.